**`create_sdk_mcp_server` (Claude Agent SDK, Python)**

`create_sdk_mcp_server` bundles custom tools into an in-process MCP server. Despite the word "server" in its name, it involves no subprocess and no network transport. The server that it returns is the unit passed to the agent. It takes a `name` and a `tools` list of functions decorated with `@tool`:

```python
import json
from claude_agent_sdk import create_sdk_mcp_server, tool

@tool("check_policy", "Look up the expense policy for a category...", {"category": str, "amount": float})
async def check_policy_claude(args):
    result = {"category": args["category"], "requires_receipt": args["amount"] > 25.0}
    return {"content": [{"type": "text", "text": json.dumps(result)}]}

policy_server = create_sdk_mcp_server(name="expense", tools=[check_policy_claude])
```